# Code review: a Claude Code script that continues the wrong conversation

**Submitted script**

```bash
claude -p "Start a review"
claude -p "What does the auth module do?"
claude -p "Continue that review" --continue
```

**Comment 1: the last line does not target the review.** This script runs Claude Code non-interactively with `claude -p` and starts two separate conversations. The `--continue` flag selects only the most recent one, which here is the question about the auth module. Whenever several conversations are in play, save the session ID of the one you care about and pass it to `--resume`.

**Comment 2: the ID is available in the JSON output.** With `--output-format json`, the output of `claude -p` includes a `session_id` field. Its value is what `--resume` takes. Piping the output through `jq -r '.session_id'` extracts the value into a shell variable.

**Suggested revision**

```bash
session_id=$(claude -p "Start a review" --output-format json | jq -r '.session_id')
claude -p "What does the auth module do?"
claude -p "Continue that review" --resume "$session_id"
```

The unrelated question in the middle no longer matters, because the final command names the review conversation directly.

**Comment 3: changing directories is safe for this pattern.** The author asked whether a `cd` between the first and last lines would break the resume. It would not. Claude Code locates a session by its ID in any project on this machine, so the command that starts the session and the command that resumes it may run from different directories. That lookup covers the same machine, so keep both commands there.